**Why the + menu may lack the sourced-report option**

When web search is unavailable in Claude Desktop on third-party platforms (3P), either because an admin turned it off or because the inference provider has none and the admin configured none, Claude's sourced reports draw only on the user's connectors. A user without any connector then doesn't see the option in the message box's **+** menu at all. The option is **Research**, and admins won't find a dedicated configuration key for it.